Design is a plugin listed in the Claude Marketplace on claude.com. Its listing says the plugin is meant to accelerate design workflows, and it describes the range of that work as running "from exploration to pixel-perfect specs." The plugin's page carries an "Add to Claude" link for adding it.